"Now, analyze AcmeGiant and AcmeDataCo using this format." is the final line of Anthropic's market-intelligence prompt for Claude, and it completes a two-step way of constraining with an example. Step one shows a single specimen of the output structure, here a `<competitor>` block written for a stand-in company called "Rival Inc". Step two names the real items to process with that structure. The words "using this format" tie the two named companies back to the specimen shown above them.